The Legal Builder Hub `uninstall` skill, in Anthropic's claude-for-legal repository, tells Claude to log every uninstall of a community skill. Claude appends an entry to `install-log.yaml` that carries the action `uninstall` and a timestamp. The stated reason for this step is to keep the audit trail intact.